An immunologist has gene counts for two control and two treated samples and wants a starting script for comparing the groups in R.

The nextflow-development skill in Anthropic's Bio-Research plugin gives a DESeq2 pattern for nf-core/rnaseq 3.22.2 output:

```r
library(DESeq2)
counts <- read.delim("salmon.merged.gene_counts.tsv", row.names=1)
coldata <- data.frame(
    condition = factor(c("control", "control", "treatment", "treatment"))
)
dds <- DESeqDataSetFromMatrix(
    countData = round(counts),
    colData = coldata,
    design = ~ condition
)
dds <- DESeq(dds)
res <- results(dds, contrast = c("condition", "treatment", "control"))
```

The script reads the raw counts file, using its first column as row names. The `coldata` data frame labels each sample through a factor called `condition`. `DESeqDataSetFromMatrix` receives the counts after `round()` is applied, along with `coldata` and the design `~ condition`. `DESeq(dds)` runs the analysis, and `results` extracts the contrast of `treatment` against `control`, which is the comparison that he wants.